Marta runs engineering at a freight company. Thirty developers want Claude Code, and she has to decide how they will all get access before anyone installs it.

Teams and organizations can configure Claude Code access in six ways:

- Claude for Teams or Claude for Enterprise, which is recommended for most teams
- The Claude Console, for organizations that prefer API-based billing
- The Claude apps gateway, a self-hosted gateway that signs developers in with the organization's identity provider and routes inference to the cloud provider the organization configures
- Amazon Bedrock
- Google Cloud's Agent Platform
- Microsoft Foundry

Marta's company has no preference for API-based billing or for a particular cloud provider, so the recommended route fits. She subscribes to Claude for Teams, invites her developers from the admin dashboard, and they log in to Claude Code with their claude.ai accounts.